**Q: I'm staring at the federation rule form for my MCP tunnel install and don't know what to type. My Helm release and namespace are both called `mcp-tunnel`.**

First register your Kubernetes cluster's OIDC issuer, then create the Workload Identity Federation rule. For the Anthropic Helm chart for MCP tunnels (research preview on Claude Platform), with release `mcp-tunnel` in namespace `mcp-tunnel`, enter:

| Field | Value |
| --- | --- |
| Subject | `system:serviceaccount:mcp-tunnel:mcp-tunnel-setup` |
| Audience | `api.anthropic.com` |
| Scope | `workspace:manage_tunnels` |

The subject identifies `mcp-tunnel-setup`, the ServiceAccount that the chart's setup component runs under. The audience is the chart's default and has no `https://` scheme. Save the rule's ID (`fdrl_...`), since it goes into `api.wif.federationRuleId`.